**Decision guide: does OG for Google Ads cover your campaign type and task?**

The Claude marketplace lists a plugin called "OG for Google Ads: Manage, Audit & Report", meant for running a live Google Ads account in plain words. Two questions help to decide whether it fits a given job.

**1. Is the campaign type named?**

The plugin includes one listed item, `google-ads`, described as "Google Ads with Opus Growth". That description names six campaign types:

1. Search
2. Performance Max
3. Shopping
4. Demand Gen
5. Display
6. App

An advertiser running any of these will find it mentioned in the `google-ads` description.

**2. Is the task named?**

The table pairs tasks claimed in the marketplace listing with related areas named in the `google-ads` description.

| Task in the listing | Related area in `google-ads` |
|---|---|
| See which search terms waste budget | search terms |
| Add negative keywords | negatives |
| Research keywords | keywords |
| Create campaigns and ads | the six campaign types; ads and extensions |
| Change budgets and bids | bidding |
| Check conversion tracking | conversion tracking |

The listing also says that the plugin can audit the account as a whole. Audiences appear among the areas of `google-ads` as well, although the listing's task summary names no specific audience task.

If both the campaign type and the task appear above, the plugin's listing claims to cover the job. For instance, reviewing wasteful search terms and then adding negative keywords are both named tasks.